Download and sync versus mount: that is the difference in how memory stores arrive in a Claude Managed Agents (beta) sandbox. Your worker does the syncing when the sandbox is self-hosted, and Anthropic does the mounting in a cloud environment. Self-hosted sessions on Claude Platform on AWS or Claude Models on Google Cloud (Anthropic managed) can't use memory stores. Where stores are supported, both methods end at the same directory, `/mnt/memory/`.